`runc`, the standard container runtime, does not separate agents' commands from the node's kernel when it runs the sandboxes of self-hosted Claude Managed Agents on Kubernetes. Those commands share the kernel with the node. As a result, a flaw in that kernel can hand an agent control of the node and of every pod running there. The sandboxed runtimes gVisor and Kata provide the separation that `runc` lacks.